**Update Workspace rejects my new name for "Default"**

*Trying to rename the default workspace to match our naming scheme. If that's blocked, can I archive it instead?*

Neither is possible. Every Claude Platform organization has a default workspace, and it cannot be renamed, archived, or deleted. The Update Workspace endpoint accepts the default workspace's `wrkspc_` ID but rejects a new name for it, which is the behavior you hit.

To follow your naming scheme, create additional workspaces with the names you want and assign members, service accounts, Developer API keys and resource limits to them. The default workspace stays in place alongside those, and it doesn't count toward the default maximum of 1,000 workspaces per organization.